**First time using the Compliance API Activity Feed. How do I narrow it to one kind of event, say chats being created?**

Pass an activity-type string to the feed's `activity_types[]` filter. Strings such as `claude_chat_created` are values that the filter accepts:

```text
GET /v1/compliance/activities?activity_types[]=claude_chat_created
```

The Activity Feed endpoint accepts a key that carries `read:compliance_activities` or `read:org_audit`, sent in the `x-api-key` header. A valid key with neither scope gets a 403 `permission_error`. `claude_chat_created` is just one of the supported values, and the other activity-type strings are passed through the same filter.